`response_obj` holds the parsed result of batch content moderation in Anthropic's Python example for the Claude API. It comes from passing the list `user_comments` and the `unsafe_categories` collection to the example function `batch_moderate_messages`. A loop over its `"violations"` array then reads the original comment, the categories and the reason for each flagged message:

```python
response_obj = batch_moderate_messages(user_comments, unsafe_categories)

for violation in response_obj["violations"]:
    print(f"""Comment: {user_comments[violation["id"]]}
Violated Categories: {", ".join(violation["categories"])}
Explanation: {violation["explanation"]}
""")
```